**Why a session's files are still there after its pod is gone**

Sandbox pods come and go in a Kubernetes deployment of self-hosted Claude Managed Agents, yet a follow-up message to a session can pick up the files from earlier work. Storage that outlives the pod makes this possible. Under the chart's defaults, every session receives its own 10 GiB volume, which stays behind when the pod disappears and holds the session's `/workspace` directory.